**Briefing: what INC-2042 is, and what it is not**

The On-Call Kit (`anthropics/oncall-kit`) is Anthropic's set of playbooks, templates and guided setup for running a CI on-call with Claude. Its README describes a loop in which an alert fires, Claude investigates and posts a first-pass diagnosis with a link behind every claim, a human decides what to do, and Claude watches the fix land and records what was learned. The repository is a reference implementation that is not maintained and does not accept contributions.

Anyone browsing the repository may come across `test-fixtures/corpus/threads/INC-2042.md`, which reads like an export from an incident channel. It is invented sample material. The title line marks it "FICTIONAL — test fixture", so it should not be cited as evidence of an incident that actually happened.

Its content is a brief chat that covers the whole arc of an incident: a bot's alert, a person's investigation, a named cause, a fix and a sign-off. The alert and the closing messages look like this:

```markdown
**alerts-bot** [2026-07-05 10:10] 🔔 `deploy-lag` firing — see #ci-alerts.
**Kai Chen**: root cause: deploy lag: migration contention.
**Kai Chen**: fix: reordered.
**Kai Chen** [+27m]: metrics back to baseline. resolving. ✅
```

Claude does not speak in this thread. Apart from the bot's alert, every message comes from Kai Chen, so the file depicts a person handling an alert rather than the Claude-assisted loop that the README describes. Real history is a separate matter: the kit's setup drafts playbooks by reading a team's own past incidents, including alert threads.